**Giving Claude lasting instructions in Claude Code**

A developer who wants Claude to follow the same guidance throughout their work might look for Claude Code's system prompt as a starting point. There is no published copy of that prompt to read. The supported route for standing instructions is to supply your own text, and Claude Code accepts it in two forms: written down in `CLAUDE.md` files, or passed through the command-line flag named `--append-system-prompt`.